# Code Review: A Greenhouse Humidity Tool in Go

This change gives a Claude API assistant a `read_humidity` tool, written with the Anthropic Go SDK. The submitted definition and schema helper:

```go
type HumidityInput struct {
	Zone string `json:"zone"`
}

func GenerateSchema[T any]() anthropic.ToolInputSchemaParam {
	reflector := jsonschema.Reflector{AllowAdditionalProperties: false, DoNotReference: true}
	var v T
	schema := reflector.Reflect(v)
	return anthropic.ToolInputSchemaParam{Properties: schema.Properties}
}

toolParam := anthropic.ToolParam{
	Name:        "read_humidity",
	Description: anthropic.String("Returns current humidity for a greenhouse zone."),
	InputSchema: GenerateSchema[HumidityInput](),
}
tools := []anthropic.ToolUnionParam{{OfTool: &toolParam}}
```

**Approved.** The plain string `Name`, the `anthropic.String` description and the pointer in `OfTool` are all correct. So are the reflector settings from `github.com/invopop/jsonschema` and the call to `Reflect` on a zero value of `T`.

**Change 1: copy `Required`.** `anthropic.ToolInputSchemaParam` has both `Properties` and `Required`, and the helper drops the second. Add `Required: schema.Required`.

**Change 2: describe the field.** Extend the tag to `json:"zone" jsonschema_description:"The greenhouse zone to read."`.

**Change 3: add the execution step.** Nothing runs the tool yet. Resolve each content block with `AsAny()`, which exposes the concrete variant. An `anthropic.TextBlock` offers `Text`, and an `anthropic.ToolUseBlock` offers `Name` and `Input`. `ReadHumidity` below is the greenhouse's existing function.

```go
for _, block := range message.Content {
	switch variant := block.AsAny().(type) {
	case anthropic.TextBlock:
		fmt.Println(variant.Text)
	case anthropic.ToolUseBlock:
		switch variant.Name {
		case "read_humidity":
			var input HumidityInput
			if err := json.Unmarshal([]byte(variant.JSON.Input.Raw()), &input); err != nil {
				panic(err)
			}
			b, err := json.Marshal(ReadHumidity(input.Zone))
			if err != nil {
				panic(err)
			}
			toolResults = append(toolResults, anthropic.NewToolResultBlock(block.ID, string(b), false))
		}
	}
}
```

The order is: dispatch on the name, decode the raw JSON input into the struct, call the function, marshal its response, and wrap the JSON string as a tool result.